**Not sure which provider value your shell scan needs?**

Use `anthropic` when Claude Code reports neither an `API provider` row nor a base URL row, unless your access comes through your organization, in which case your administrator should tell you the value. A row reading `Microsoft Foundry`, `Google Vertex AI`, or `Amazon Bedrock` points to `foundry`, `vertex`, or `bedrock`. Other providers, `Amazon Bedrock (Mantle)` among them, call for a scan in a Claude Code session. You see these rows by running `claude` and entering `/status`, and the value goes to `--provider` on the Claude Security plugin's `claude-security` command.